**Q: I assumed prompts on an MCP server were fixed text. Mine needs to know which document the user means. Is there any way to pass that in with Python's FastMCP?**

Prompts on an MCP (Model Context Protocol) server can take parameters, so the text need not be fixed. In Python's FastMCP, you declare each parameter as a typed argument of the prompt function and give it a `Field` with a description:

```python
@mcp.prompt(
    name="format",
    description="Rewrites the contents of a document in Markdown format",
)
def format_document(
    doc_id: str = Field(description="Id of the document to format"),
) -> list[base.Message]:
    # Return a list of messages
```

In this signature, `doc_id` is a string parameter, and its description explains that it identifies the document to format. The function body can then place that value into the messages it returns for Claude.